A 60% drop in cost, together with higher accuracy rates, is the result that Anthropic's case study reports for one insurance workflow: the processing of loss run documents. These are complex documents in inconsistent PDF formats, from which AI now extracts structured data. The company behind the number is the insurance platform Newfront, which automated the work with Claude.